**Controlling how an agent's sandbox is built**

To shape the sandbox in which an agent's tools run, for example its network access, a developer sets the environment configuration in Claude Managed Agents, which is in beta. Provisioning happens as the first step after a user event reaches a session, meaning a running instance of the agent. The session points to its environment through `environment_id`, as in this Python SDK call, where `client` is an `Anthropic()` client and `agent` and `environment` were created earlier:

```python
session = client.beta.sessions.create(
    agent=agent.id,
    environment_id=environment.id,
    title="Quickstart session",
)
```